The `text_editor` tool on `/v1/messages` is listed as Eligible for HIPAA. This is the text editor tool, defined by Anthropic, through which Claude views, creates and edits text files. HIPAA readiness is one of two data handling items recorded for it. The other is zero data retention, which is also Eligible, with restrictions that apply to Covered Models.